"We stopped using it in March, so it's gone, right?" asks the manager of a veterinary clinic scheduling product, talking about the connection Claude once used to reach the appointment system. It isn't gone. An MCP tunnel in Claude Enterprise does not disappear because nobody uses it. Its tunnel stack, the software installed on the team's cluster or host, goes on running until someone removes the tunnel. The tunnel's tokens and its certificate authority (CA) also remain where they were stored, on that same cluster or host.

Clearing all of this out requires the tunnel removal procedure, which covers the connectors, the stack, the archive step in claude.ai and the stored credentials. The team should be sure before starting, since removing a tunnel cannot be undone.